An engineering director, Hassan, approved time for his teams to write shared instructions for their coding agent. A quarter later he is asked whether the effort helped, and he needs numbers he can actually pull.

Anthropic's AI-native SDLC playbook proposes two measures for CLAUDE.md, the repo file that gives Claude the context a new joiner would need.

The leading indicator is how frequently Claude repeats a mistake that the file ought to have prevented. The corrections and edits made to CLAUDE.md should be tracked in git history, so Hassan can follow them there.

The lagging indicator concerns people: how long it takes a new member of the team to get a first pull request merged. That figure comes from PR history.